Kenji, a contracts manager at a construction firm, is staring at an empty file. He has been asked to write down his team's usual negotiating positions for an AI tool and does not know which topics to cover.

The README of Anthropic's Legal Productivity Plugin (GitHub repository anthropics/knowledge-work-plugins) supplies an example `legal.local.md` playbook as a template. Its headings are:

```markdown
# Legal Playbook Configuration
## Contract Review Positions
### Limitation of Liability
### Indemnification
### IP Ownership
### Data Protection
### Term and Termination
### Governing Law
## NDA Defaults
## Response Templates
```

Contract Review Positions covers those six clause types. NDA Defaults holds the baseline terms for non-disclosure agreements. Response Templates is where Kenji configures paths to template files or defines inline templates for common inquiries. The default examples reflect U.S. positions, so teams under other legal systems must customize them before relying on the plugin's analysis.